**Why does my "streaming" output lag and then appear all together?**

*I loop over `stream.text_stream` with `print(text, end="")`. Is Claude sending the text late?*

Check your print call first, because it's missing the flush. When streaming from the Claude API in Python, always flush output so that each token shows immediately. The form to use is `print(text, end="", flush=True)`: `end=""` keeps the chunks running together, and `flush=True` pushes each one to the screen as it arrives.

```python
with client.messages.stream(
    model="claude-opus-5-6",
    max_tokens=64000,
    messages=[{"role": "user", "content": "Write a story"}]
) as stream:
    for text in stream.text_stream:
        print(text, end="", flush=True)
```

The same call applies in async code, inside `async for text in stream.text_stream:`.